# The pull request badge in the Claude Code footer

When your current branch has an open pull request, Claude Code places a clickable link in the footer, for example "PR #446". The color of its underline reports the review state. Green means approved, yellow means that review is pending, red means that changes were requested, and gray marks a draft. To open the pull request in a browser, `Cmd+click` the link on macOS or `Ctrl+click` it on Windows and Linux. Once the pull request merges or closes, the badge goes away.

The status updates as soon as certain commands succeed in the session: a `git push`, or a `gh pr` command that alters the pull request, such as `gh pr create` or `gh pr merge`. If `CLAUDE_CODE_DISABLE_NONESSENTIAL_TRAFFIC` is set, Claude Code performs no pull request or merge request status checks.

The badge is drawn as a hyperlink even where Claude Code can't detect that the terminal supports hyperlinks, a common situation over SSH or inside tmux. Setting `FORCE_HYPERLINK=0` makes it plain text.

Reading the status of a GitHub pull request requires a GitHub token, and the host of the repository's remote decides where Claude Code looks:

| Remote host | Accepted token |
| :- | :- |
| github.com | `GH_TOKEN`, `GITHUB_TOKEN`, or the token saved by `gh auth login` |
| GitHub Enterprise host set as `GH_HOST` | `GH_ENTERPRISE_TOKEN`, `GITHUB_ENTERPRISE_TOKEN`, or the token saved by `gh auth login --hostname <host>` |
| Any other GitHub host | Only the token saved by `gh auth login --hostname <host>` |